**Troubleshooting: a data controls update for a Google Cloud project fails**

*Applies to:* the beta Update Google-Managed Project Data Controls endpoint of the Claude API, `POST /v1/organizations/providers/google/projects/{project_number}/data_controls` on `https://api.anthropic.com`.

**Symptom: HTTP 403.** Check which kind of credential is in the `Authorization: Bearer` header. An Admin API key gets a `403` here, because the endpoint needs a credential that identifies a user or a service account. Switch to an OAuth access token carrying the `org:admin` scope, or to an organization-scoped API key belonging to a user or service account whose organization role can update these controls. The `admin`, `owner` and `primary_owner` roles can.

**Check: the path segment.** The value between `projects/` and `/data_controls` must be the Google Cloud project's number, such as `123456789012`. A project ID is the wrong identifier. Confirm also that the method is POST and that your organization has proved it owns the project.

**Check: the headers.** Compare your request against these lines, which come from the reference call:

```bash
-H 'Content-Type: application/json'
-H 'anthropic-version: 2026-10-21'
-H 'anthropic-beta: google-managed-data-controls-2026-09-01'
-H "Authorization: Bearer $ANTHROPIC_API_KEY"
```

The beta value is `google-managed-data-controls-2026-09-01` and the version value is `2026-10-21`. The two dates differ, so a header copied by hand can easily end up with the wrong one.

**Symptom: HTTP 409 with `gcp_project_controlled_by_another_organization`.** The code appears in `error.details.error_code`. Another organization has controls on for the project, or turned them off recently, and the message says how long to wait.